# The unified Claude experience: chat and Cowork together

The unified Claude experience is a way of working in the Claude apps where chat and Claude Cowork share one conversation. Without it, a person picks **Chat** or **Cowork** before starting. With it, that choice disappears, and the person begins by typing what they need.

## Range of work

One conversation covers two kinds of request. For a quick question, Claude answers the way it does in chat. For something more complex that takes several steps, Claude carries out the work and hands it back as finished files that the person can edit. Research, reports, spreadsheets, and presentations are typical of this second kind.

The person's job is to describe the outcome. Claude then uses whichever tools that piece of work needs. Someone who wants a spreadsheet asks for the spreadsheet in the same message box where they would ask a one-line question.

## Who has it

| Plan | Availability |
|---|---|
| Pro, Max, Ultra | Available on web, desktop, and mobile |
| Team | Available where **Chat and Cowork unified** is turned on |
| Enterprise | Available where **Chat and Cowork unified** is turned on |

The distinction in this table matters when advising someone. A Max subscriber is on a plan that offers the unified experience on all three platforms, while an employee on a Team or Enterprise plan has it only when **Chat and Cowork unified** has been turned on.